**How to change, update, or remove a saved login in Claude**

A saved login is a website username and password that Claude uses to sign in for you in its browser. Saved logins are a beta feature, rolling out gradually to Pro, Max, and Ultra plans in the US.

1. Go to Settings > Capabilities > Saved logins.
2. Select the login you want to change.
3. Choose one of the three actions below.

**Switch the permission mode.** You can move a login between "Ask every time" (you approve each sign-in with your passkey) and "Always allow" (Claude can sign in without asking). Have your passkey ready, because switching needs it, and you may have to type the site's password again. When you go back to "Ask every time," complete the step that locks the login with your passkey. Until you finish that step, Anthropic still holds the key to decrypt the password.

**Update password.** Use this after you change your password on the website itself. It replaces only the copy Claude has saved and does nothing to the password on the site. Saved passwords expire 90 days after they were last saved, and updating starts that 90-day period again.

**Remove.** This deletes the password, the site, and the username from your saved logins, with no way to undo it. Removal doesn't end a session that is already open, so Claude stays signed in to any site where it had already signed in.